OAuth scopes in Workload Identity Federation on Claude Platform number five: `workspace:developer`, `workspace:inference`, `workspace:manage_tunnels`, `org:admin`, and `flagged_messages:read`. You set one through the `oauth_scope` of a federation rule, the rule evaluated when an identity provider's JWT is exchanged for an Anthropic access token. That choice determines which Claude API endpoints the minted token can call. Any request to an endpoint beyond the scope returns HTTP 403.